`custom-connector` is the Claude for Manufacturing skill for systems the plugin does not support, such as SAP or an MES (manufacturing execution system). It works down a seven-tier ladder and stops at the highest rung that actually works. In order, the tiers are vendor MCP, community MCP, a scoped API wrapper, a read-only database view, a Zapier bridge, screen automation as a last resort, and a scheduled export. MCP here refers to a server through which Claude connects to the system.